At a fund with a large number of wallets, a data engineer asks for everything in one request, wallet balances and DeFi holdings together, and the request never finishes. The `tres-asset-balance-validation` skill in the TRES Finance plugin for Claude Code warns about this case. According to the skill, the TRES GraphQL `internalAccount` query times out for large organizations when it requests both `balances` and `positions`.

The skill's answer is to split the work into two separate queries. The first uses `internalAccount` to fetch wallets and balances only, leaving `positions` out. DeFi positions are fetched in a later step with the dedicated `getStatelessWalletsPositions` query, which returns current positions only. The engineer can follow the same split.